# How to compare Security posture results between two runs

A scheduled job can save each response from the Compliance API endpoint `GET /v1/compliance/organizations/{organization_id}/security_posture` and compare it with earlier ones for the same organization. These steps keep gaps from looking like improvements.

**1. Record a 404 as missing data.** A 404 says nothing about whether the organization has failed controls. Its body is identical for every cause, and identical to the body for a path that does not exist. Do not retry it at once.

**2. Look for controls that vanished.** The response leaves some controls out and does not name them. Compare `id` values, as in this Python function, where `earlier` is a list of saved response bodies and `current` is the newest:

```python
def gaps(earlier, current):
    seen = {c["id"] for body in earlier for c in body["controls"]}
    now = {c["id"] for c in current["controls"]}
    unread = [c["id"] for c in current["controls"]
              if c["status"] == "not_evaluated"]
    return sorted(seen - now), unread
```

Never treat an omitted control as Passed. The comparison cannot detect a control that was absent from every response.

**3. Flag unreadable controls.** A `failed` count can shrink because a setting could not be read. Such an entry is rated `descriptive` and has the status `not_evaluated`, which the function also collects.

**4. Handle `not_attested` with care.** This rating includes `attestation_not_enabled` entries, which the Security posture page shows as Descriptive and does not count.

**5. Compare responses with responses.** The page counts controls that the response omits, so both the passed number and the total can be higher there. It shows Passed for a failing automatic check with a Completed attestation in effect, which the response rates `failed`. Each request and each page load also evaluates everything afresh, so a setting can change, or be unreadable, for only one of them.